Windows NT-namespace paths, the ones written with the `\??\` prefix, were rejected in five more places as of Claude Code 2.1.234 (August 17, 2026): remote file reads, session restore, CLAUDE.md includes, workflow scripts and file uploads. The change was a security measure that hardened the remaining pre-approval file accesses against the NTLM credential-leak vector.